**Usage report timing when measuring user profile attribution**

The usage endpoint of the Usage and Cost Analytics API (beta) trails live traffic: data typically shows up within 4 hours and can need up to 24 hours. On the Claude API and Claude Models on Google Cloud (Anthropic managed), you call it with `group_by[]=user_profile_id` to see how much usage carried an end customer's ID. Choose a short, recent range such as one day. A long range can time out, and it also pulls in traffic from before you began sending user profile IDs.